The tool loop in your Messages API code needs a check during a migration to Claude Opus 5.6 under one condition: you use both server tools and client tools. The trigger is the combination of the two kinds. The starting model plays no part, since the item is listed for Claude Opus 5.5, earlier Opus models, and Claude Sonnet 5 or later.